**Q: I'm a clinical professor and a little nervous about changing settings. What actually happens, step by step, after I type `/legal-clinic:customize`?**

The customize skill in Anthropic's legal-clinic plugin lays out five steps for Claude:

1. Read the config that holds your clinic profile.
2. Show a grouped map of the profile, with a one-line summary of each current value.
3. Ask what you want to change.
4. Make the change.
5. Close.

Step 4 has its own order. Claude is told to show the current value, ask for the new value, explain what changes downstream, confirm with you, and then write it to the config. Confirmation therefore comes before the write. The closing message says that your next output will reflect the change.